About 1450 credits versus about 1500 credits separates the two ways of building a roughly 36-second, 3-act promo from Seedance 2.0 R2V (reference-to-video) segments. The lower figure covers single-ref style: three R2V calls from one original image and no image edits. The higher figure covers angle-cut style, which adds two image edits to the same three calls. Both numbers are estimates from the UGC video pipeline document of the QuickDesign skill.